**We persist history only when a run succeeds. For resuming conversations that use Claude's async tools, when is the right moment to save?**

Save `messages` right after your cleanup code ends the running calls, and do it even if the loop failed. Cleanup adds the final results that the loop didn't send and a `failed` result for each stopped call. It sends no Messages API request, so those results exist only in your local `messages` until you save them.

In Python, put the save in the same `finally` block:

```python
try:
    run_loop()
finally:
    end_running_calls()
    save_messages(messages)
```

All three functions are your own: `run_loop()` talks to the API, `end_running_calls()` is the cleanup, and `save_messages()` writes to your storage.